**Q: I'm building a voicemail feature on Zoom Phone. What can the REST API actually do with voicemails?**

The Zoom Phone API reference in the Zoom plugin's rest-api skill (`phone.md` in the GitHub repository anthropics/knowledge-work-plugins) lists 7 operations under its Voicemails tag. They let you list a user's voicemails, list the account's voicemails, get voicemail details from a call log, get details by voicemail ID, download a voicemail, delete one, and update its read status. Every path is relative to the base URL `https://api.zoom.us/v2`, so the account listing is `GET https://api.zoom.us/v2/phone/voice_mails`. The file mirrors Zoom's official API Hub OpenAPI document, and it advises checking each operation's API Hub page for the exact scopes before implementing.